The credits and seats that an agency has in Claude for Government are held in what is called a billing account. There may be just one such account or several, and Anthropic sets them up with the agency. Anyone looking for the source of an organization's seats or of the balance it draws on should look to the billing account that funds it.